**Worked example: reading objects from Claude organization analytics**

An administrator is reviewing data from the Analytics API for Claude organizations. The numbers below are illustrative.

The first item is an `AnalyticsLinesOfCode` object, which reports lines of code added and removed via Claude Code:

```json
{
  "added_count": 420,
  "removed_count": 150
}
```

Both fields are numbers. Here `added_count` shows 420 lines added and `removed_count` shows 150 lines removed, a net change of 270 lines.

Next comes an `AnalyticsPluginClaudeCodeMetrics` object, describing one plugin's Claude Code activity on a given day:

```json
{
  "distinct_session_plugin_used_count": 12
}
```

The plugin was invoked in 12 distinct Claude Code sessions. The field counts sessions, so several invocations within one session count once.

The Cowork equivalent, `AnalyticsPluginCoworkMetrics`, has a field of the same name that counts distinct Cowork sessions. Suppose it reads:

```json
{
  "distinct_session_plugin_used_count": null
}
```

The field's type is number or null in both objects. Null appears on aggregated rows where a distinct count cannot be computed, so the administrator records this value as unavailable and does not enter it as zero.

Finally, a colleague asks about one member's use of Claude Science. None of the objects above covers that product. The relevant type is `AnalyticsScienceMetrics`, which holds Claude Science activity metrics for a single user on a given day.